You inherit a service that calls Claude, and nobody remembers how it was set up. Read the destination host in its request URLs. Traffic sent to an Agent Platform host, for instance `aiplatform.googleapis.com`, identifies Claude Models on Google Cloud (Google managed). If requests go to `claude.googleapis.com` instead, the service runs on Claude Models on Google Cloud (Anthropic managed). An API key paired with `api.anthropic.com` means neither Google Cloud offering is in use.